**Text Chunking in a RAG Pipeline for Claude**

Retrieval Augmented Generation (RAG) answers a question by finding relevant pieces of a document and placing them in the prompt next to the question. Those pieces are called chunks, and cutting documents into them is called text chunking. For developers building RAG with the Claude API, chunking is among the most critical steps, since the way a document is divided shapes the quality of the entire system. Badly made chunks can bring irrelevant context into the prompt, and the AI may then give an answer that is completely wrong.

Picture a report with one section on medical research and another on software engineering. A user asks, "How many bugs did engineers fix this year?" The medical section happens to call XDR-47 a "bug" in a different sense of the word. Under a poor chunking scheme, that medical passage can be the one placed in the prompt, while the engineering content the user wanted is passed over.

There are three main ways to make chunks:

- **Size-based chunking** cuts text into strings of equal length.
- **Structure-based chunking** follows headers, paragraphs and sections.
- **Semantic-based chunking** groups consecutive sentences whose meanings are related.

A fourth option, sentence-based chunking, is a practical middle ground that groups whole sentences together.

None of these is the best strategy in every case. The right pick depends on the particular documents, the use case, and how much implementation complexity a team will accept in exchange for higher chunk quality.